A handover note at a community radio station lists two similar-looking names for the agent that will click through the desktop playlist scheduler. The new developer suspects that one is a typo, and she also wonders whether the studio's 2560×1440 screen captures are too large to send.

Neither name is a mistake. Claude Opus 4.8 supports computer use through both of these:

```text
computer_toolset_20260801   (toolset)
computer_20251124           (tool version)
```

On image size, computer use with Claude Opus 4.8 works across resolutions until it reaches a ceiling of 2576px / 3.75MP, where MP means megapixels. The studio's captures come to about 3.69MP, and neither side exceeds 2576 pixels, so they sit within the maximum. A 5120×2880 capture from the manager's larger display would be over it.